Update Bundle Repositories is the beta Claude API endpoint for Claude Tag that replaces the GitHub repositories a Bundle grants Claude write access or read-only access to. Its rule for competing changes is based on order. When two updates are made to a Bundle's repositories, the later of the two wins. The endpoint is reached at `POST /v1/organizations/claude_tag/bundles/{bundle_id}/repositories`.